**A conversation at the Inference hooks health panel**

Two colleagues at a Claude Enterprise organization have the Inference hooks settings page open. The feature sends prompts and tool calls to their AI security server for an allow or deny verdict.

**Dana:** **Failures per minute** is way up. Has enforcement stopped?

**Raj:** Look at **Circuit breaker tripped**. The breaker stops enforcement after sustained failures attributable to our server, and that field shows when it last tripped. It's empty. The failure rate counts everything, including network and DNS errors that never trip it.

**Dana:** How recent is the number?

**Raj:** It averages webhook failures over the last 2 minutes.

**Dana:** **Recent errors** is full of `DlpWebhookTransportError` · `webhook_error`. That category means it's our server.

**Raj:** It means our endpoint or the connection to it. A network problem on Anthropic's side can show up under the same label, so check before we blame the server.

**Dana:** And this one, `DlpWebhookRelayError` · `relay_error`?

**Raj:** That failure was inside Anthropic's systems. Usually our server wasn't contacted at all, and it doesn't count toward the breaker.

**Dana:** I can't find **Block rate**.

**Raj:** It shows denials as a share of our server's verdicts, but only while the rollout percentage is below 100. We're at 100.

**Dana:** The failures just dropped to zero, and **Endpoint status** says Healthy. Are we done?

**Raj:** Healthy is one of four values, along with Tripped, Not enforcing, and Not configured, which you see before an endpoint is saved. But the panel is best-effort. When Anthropic can't read the counters, it shows zero failures and no errors instead of reporting its own problem. I'll check our server's logs to confirm.